The Supabase connector in the Claude marketplace includes tools for organizations, projects and cost. Two concern organizations: `list_organizations` and `get_organization`. Six concern projects: `list_projects`, `get_project`, `create_project`, `pause_project`, `restore_project` and `get_project_url`. The remaining pair, `get_cost` and `confirm_cost`, are the connector's cost tools.